**The Channel instructions field in Claude Tag**

**Channel instructions** is a field on the **Configure** page of Claude Tag (Claude in Slack). It holds standing rules for a single Slack channel, and those rules outrank channel memory, the preferences people have asked Claude to remember in that channel. Members of the channel can edit the field themselves unless an admin has restricted editing. What you write there applies to that channel only.